**EFS platform application on Bedrock: what do I run first?**

Enable outbound identity federation in the AWS account that you're applying with:

```bash
aws iam enable-outbound-web-identity-federation
```

Outbound identity federation lets AWS confirm to Anthropic that the account is yours. It comes before you start the application itself, so run it ahead of `aws bedrock start-trusted-access-program-account-application`. This is the opening step for a company that serves Claude to its own customers through Amazon Bedrock and wants to offer them Enterprise Frontier Safeguards (EFS). The process requires AWS CLI 2.42.0 or later, plus permission to apply from your Anthropic and AWS account teams.